# Postmortem: a summarizer on the Claude API stalls late in the month

**What happened.** In this illustrative incident, a news-summarizing service on the first-party Claude API began receiving 429 `rate_limit_error` on every call. Workers backed off and retried for hours without one success.

**First theory.** The on-call engineer assumed a rate limit and cut concurrency. Nothing improved.

**Causes reviewed.** A 429 has five possible origins, and the team went through each:

1. A rate limit was hit.
2. The organization reached the monthly spend cap of its usage tier.
3. A spend limit on the Claude Code workspace was reached.
4. Usage climbed sharply enough to trigger ramp limits, which can happen below the rate limits.
5. The organization spent its share of time for compiling JSON output schemas.

Traffic was flat, and the service used neither the Claude Code workspace nor JSON output schemas.

**Finding.** The responses lacked a `retry-after` header, and the error code identified the tier spend cap. That kind of 429 goes on failing until access resumes, so backoff could never have helped.

**Statuses that would have pointed elsewhere.** Had usage reached a spend limit that the team itself set on the organization or on this workspace, the API would have answered 400 `invalid_request_error`, the status also used for format and content problems. The Claude Code workspace is the exception, since its limits can produce a 429. A problem with payment information would have been a 402 `billing_error`, fixed by reviewing payment details in the Claude Console, or in AWS Marketplace for customers of Claude Platform on AWS.

**Actions.**

- The 429 handler now reads the error code and stops retrying on a spend cap.
- The 400 alert now shows the error message, so a reader can see whether it names a fault in the request.